A docketing clerk returns from leave to find a missed payment date and needs to know whether the asset can still be saved. In the register of the `/ip-legal:portfolio` skill, from the IP Counsel plugin in Anthropic's claude-for-legal repository, each deadline carries one of six status values:

- `upcoming`: more than 90 days out.
- `due_soon`: due within 90 days and not yet filed.
- `overdue`: past the primary due date, within the grace window if there is one.
- `grace`: explicitly flagged as in the grace period, which carries a surcharge.
- `lapsed`: past grace with no action, so the asset is effectively lost unless revivable.
- `filed`: action completed this cycle.

A `grace` status tells the clerk that acting now costs extra, while `lapsed` means the remaining question is revival. He confirms the computed dates with the registry before paying.